**Q: My company runs everything on Google Cloud and wants Claude through Vertex AI. I already know `@anthropic-ai/sdk`. Is that the npm package I should use?**

No, there is a separate package for that route. The Anthropic SDK for Google Vertex, published on npm as `@anthropic-ai/vertex-sdk`, is the TypeScript/JavaScript library that gives you access to the Claude API via Google Vertex AI. The package you already know, `@anthropic-ai/sdk`, is the one for the direct Claude API at api.anthropic.com.

Choose by where your requests go. Calls to Claude that pass through Google Vertex AI use `@anthropic-ai/vertex-sdk`. Calls sent straight to api.anthropic.com use `@anthropic-ai/sdk`.